**Ten marketplace validations a minute**

A Claude Enterprise organization can run at most 10 plugin marketplace validations per minute, counting repository and archive checks together, and every one of them also counts as a read. These runs do not appear on the Activity Feed. To make them, a key needs `read:plugins` or `write:plugins`; holding just `read:compliance_org_data` or `read:org_audit` is not enough. The Plugins API endpoints subject to these terms are `POST /v1/organizations/plugin_marketplaces/validate_repository` and `POST /v1/organizations/plugin_marketplaces/validate_archive`.